A support lead at an accounting firm, Dana, is drafting a notice for colleagues who use Claude Desktop through the firm's LLM gateway. They let Claude run without approving each step, and they want to know what they will notice after the February 2027 change.

Her notice concerns Auto mode, in which Claude's actions are reviewed and risky ones are blocked. Claude Code's built-in safety check ends on February 16, 2027. From then on, Auto mode depends on the review done by the model provider behind the gateway, which returns a decision, called a verdict, on each action. Dana can describe two outcomes. A session that receives the provider's verdicts keeps working as it did before. When an action needs a review and none arrives, that action either waits for a user to approve it or does not run.